**Tools for a coding agent: shell and file edits**

*Building a coding agent on the Claude API. It needs to run commands and change source files. Do I design those tools from scratch?*

Two ready-made schemas cover those jobs. The bash tool is for shell commands, and it uses a persistent session that keeps its state from one command to the next. The text editor tool lets Claude view text files and modify them, which suits debugging, fixing and improving code. Both are Anthropic-schema client tools: Anthropic publishes their schemas and trains Claude on them, so you skip schema design. You do still write the execution side, because your application runs each command or edit and sends back the `tool_result`.